**AWS Signature Version 4 in the Archive Agent example**

AWS Signature Version 4 (SigV4) is how the curl example for Archive Agent authenticates. Archive Agent is the beta endpoint that archives a Claude Managed Agents agent on Amazon Bedrock. Three options do the work:

```bash
--aws-sigv4 "aws:amz:$AWS_REGION:bedrock" \
--user "$AWS_ACCESS_KEY_ID:$AWS_SECRET_ACCESS_KEY" \
-H "x-amz-security-token: $AWS_SESSION_TOKEN"
```

The first names the region and `bedrock`, the second passes the access key ID and secret access key joined by a colon, and the third sends the session token as a header.